**Diagnosing a Broken Zoom App: A Symptom Guide**

The `zoom-apps-sdk` skill in the Zoom plugin for Claude (anthropics/knowledge-work-plugins) claims that 90% of issues with Zoom Apps, which are web apps running inside the Zoom client, come from three causes: the domain allowlist, the global variable conflict, or missing capabilities. Match the symptom to one of the cases below.

**If the app shows a blank panel and no error,** suspect the domain allowlist configured in the Zoom Marketplace. It must contain the app's own domain, `appssdk.zoom.us`, and any CDN domains. Developers using ngrok for local work should check whether it was restarted, because the URL changes on restart and Marketplace has to be updated each time.

**If you see "SyntaxError: redeclaration",** the cause is the global variable conflict, which the skill ranks as the #1 gotcha. The SDK's CDN script already defines `window.zoomSdk` globally, so declaring `let zoomSdk = ...` fails in Zoom's browser. Use the NPM import, or pick another name:

```javascript
let sdk = window.zoomSdk
```

**If an SDK capability throws an error,** look at the `config()` call. It has to run first and name every capability the app uses, since unlisted ones throw. Check `unsupportedApis` for compatibility with the client version.

**If `config()` itself throws,** confirm that the page is running inside Zoom. The SDK works only in the Zoom client.

**If an API call fails silently,** the skill's quick reference directs you to OAuth scopes. Add the required scopes in the Zoom Marketplace.